**Pointing the Zoom Video SDK at Zoom For Government through initialization arguments**

Zoom For Government (ZFG) can be reached by changing what is passed to `client.init`, as an alternative to installing the ZFG-specific package version `1.11.0-zfg`. The Zoom plugin for Claude shows the call with a zoomgov.com URL in place of `'Global'` and an options object as the third argument.

```javascript
client.init('en-US', 'https://source.zoomgov.com/videosdk/1.11.0/lib', {
  webEndpoint: 'www.zoomgov.com',
});
```

As with any ZFG use, the app needs a separate SDK key from marketplace.zoomgov.com. The plugin's guide labels this approach Option 2, Custom WebEndpoint.